`github.com/anthropics/anthropic-sdk-go/bedrock` is the package that provides Amazon Bedrock support in the Anthropic Go SDK. A Go project that calls Claude on Bedrock's `bedrock-runtime` endpoint, the one that offers the `InvokeModel` and `Converse` APIs, installs it with one command:

```bash
go get github.com/anthropics/anthropic-sdk-go/bedrock
```

The path is the SDK's `anthropic-sdk-go` path followed by `/bedrock`.